# Questions and answers: where the `fallbacks` field works

**What is it, and where is it offered?**
`fallbacks` is the `beta/messages/create` field that enables server-side fallback, in which the API retries a refused request on another Claude model. Send it with the `server-side-fallback-2026-07-01` header. The feature is in beta on two platforms: the Claude API and Claude Models on Google Cloud (Anthropic managed).

**Which models support it?**
From the Fable family, `claude-fable-5-2`, `claude-fable-5-1` and `claude-fable-5`. From Mythos, `claude-mythos-5-2` and `claude-mythos-5-1`. From Opus, `claude-opus-5-6`, `claude-opus-5-5` and `claude-opus-5`. From Sonnet, `claude-sonnet-5-6` and `claude-sonnet-5-5`.

**Can a batch request include it?**
No. Batch processing doesn't accept the field.

**How are tokens counted for the fallback models?**
Token counting rejects `fallbacks` too, so make the count with each model's own ID.

**Can it be layered on client-side fallback?**
The SDK raises an error for that pairing. Send these requests from a client that has no middleware.

**Does it work with fallback credit?**
Partly. The `server-side-fallback-2026-07-01` and `server-side-fallback-2026-06-01` betas double as fallback credit betas, so a refusal carries the token fields and may return a token. A request can't hold both that token and `fallbacks`.

**Will the second model use the first model's prompt cache?**
It won't, since each cache belongs to one model. It also goes without any preserved thinking blocks that it can't read.

**What happens to the service tier and context management?**
Every attempt takes the request's `service_tier`. Compaction and context editing carry over, although a declined summary isn't retried on another model.